**Where wrong answers arise in a chain of manufacturing skills**

When several skills run in sequence, errors arise at the joins, the points where one skill's output is passed to the next. That is the view taken in the contracts README of Claude for Manufacturing, a plugin in anthropics/claude-plugins-official, which holds that a chain consists of those joins rather than of its steps. The plugin therefore fixes the shape of each passed payload in a file of its own. These files are called handoff contracts and are kept in `shared/contracts/`.